**Pointing Claude Code at extra agent definitions in a plugin**

Grouping agents by specialization, keeping general-purpose agents apart from task-specific ones, and loading agents from plugin dependencies all call for agent definitions stored in additional directories or files. A Claude Code plugin declares those locations with one path string or an array of path strings, written the same way as for its `commands` field. The manifest field that does this is `agents` in `plugin.json`, whose default is `["./agents"]` and whose example value in the plugin-dev manifest reference is `"./specialized-agents"`.